**`built_in` in the MCP server details passed to hooks**

`built_in` joined the MCP server details that Claude Code hooks receive in version 2.1.337, released on December 4, 2026. Claude Desktop sets `built_in` on its own MCP (Model Context Protocol) servers. Hook authors should note that some of those Desktop servers run commands or control the computer, so a server marked `built_in` is not necessarily limited to passive tasks.